An IT lead at a freight brokerage wants to see the arguments that Claude passes to tools. She changes the organization's settings one morning and wonders which work will include the new detail.

She is using Cowork's OpenTelemetry monitoring, available on Team and Enterprise plans. Its **Content capture** checkboxes, under **Organization settings > Data and privacy > Monitoring**, choose what events carry beyond metadata. Not every organization has the checkboxes yet.

After she saves **Tool inputs**, new Cowork sessions follow the selection that is saved when they start, and new chats can follow it too. A Cowork session on a user's computer reads the selection at its start. If it can't read the selection, it carries no content. Such sessions need Claude Desktop 1.26832.0 or later, because earlier versions ignore the checkboxes.